**How `availableModels` matches entries in Claude Code**

`availableModels` is Claude Code's model allowlist. An entry can match as an alias such as `opus`, as a version prefix such as `claude-opus-4-8`, or as the full provider-form model ID. Before comparing, Claude Code removes any `[1m]` suffix from the entry and from the requested model, but it leaves provider prefixes such as `us.anthropic.` in place. To allow a specific model, either map it through `modelOverrides` or list its full provider-form ID. For a pinned model, that ID is the value in its `ANTHROPIC_DEFAULT_*_MODEL` variable.